A strategy analyst at a robotics manufacturer has been asked to brief her director on a single rival. The director wants to know where that rival's technology is strongest and which patents show it best. The analyst suspects some filings sit under the names of companies the rival owns.

The competitive-patent-analysis skill in the Patsnap IP Plugin, Patsnap's plugin for Claude, fits this brief. It is meant for analyzing one company's strongest technology directions and representative patents. Its instructions tell Claude to confirm the company and its subsidiaries, which speaks to her worry about filings under other names. They also tell Claude to verify patent families, meaning groups of related filings, where the data permits. That condition is part of the instruction, so family verification depends on the data allowing it.